Remote session transcripts in Anthropic's Compliance API, which cover sessions in the cloud such as Cowork cloud sessions, come with two caveats. They do not include every message that Claude received during the session. In addition, not every message with the `user` role was written by a person. The transcripts do carry user prompts as `text` blocks, assistant text responses, and tool calls and results.